**Q: For a Managed Agents grant, I check that `aud` contains my issuer somewhere in the array and skip `typ`. Good enough?**

Both checks need tightening. A workload authorization grant, the beta JWT that identifies an agent in Claude Managed Agents, has to carry the `typ` header `oauth-wag+jwt`, so verify that value.

For the audience, "contains" is too loose. The `aud` claim must be exactly your server's issuer, the URL that identifies your authorization server. Two forms are acceptable: a plain string, or an array in which it is the only item. If your issuer is `https://auth.example.com`, this passes:

```json
{ "aud": ["https://auth.example.com"] }
```

An array with any additional audience fails the check.